**Q: What's in "Company 101"?**

Company 101 is Section 2, pages 6-17, of the equity research report assembled in Task 5 of the initiating-coverage skill in Anthropic's financial-services repository. It holds the company and market background, with each part copied verbatim from the Task 1 company research document and converted to Word formatting. There are eight level 1 headings, in this order:

1. Company Overview
2. Company History
3. Management Team
4. Products & Services
5. Customers & Go-to-Market
6. Industry Overview
7. Competitive Landscape
8. Market Opportunity

Claude's DOCX skill does the conversion from the research markdown during Phase B of assembly.